The `source` field appears on each member's effective spend limit row in the Spend Limits API for Claude Enterprise. It names the level from which that member's limit resolved: `user` (a per-user override), `seat_tier`, `rbac_group` or `organization`. Scope types are an open set, so code that branches on them should fall through on an unknown value and not fail.